A product owner at a retail analytics firm has a request from a big account. Sometimes such a request belongs with work already planned, and sometimes it deserves to become planned work of its own. She asks which Claude tools handle those connections in her planning system. The Dragonboat plugin for Claude lists four:

```
link_portfolio_item_to_integration
link_portfolio_item_to_request
link_request_to_portfolio_item
promote_request_to_portfolio_item
```

Two of the link tools join requests and portfolio items, one named from the item's side and one from the request's side. A third links a portfolio item to an integration. The fourth tool, `promote_request_to_portfolio_item`, is named for turning a request into a portfolio item, which fits her second case. The plugin requires a Dragonboat account with MCP enabled.